An agent, in Claude Managed Agents terms, is the object created with `POST /v1/agents`, and that request opens every flow. It stores a configuration (model, system prompt, tools, MCP servers, skills) that is persisted and versioned. After one creation, its ID is supplied each time a session starts. A session, which is a stateful interaction with an agent, cannot exist unless the agent was created first. In the Python SDK the reference looks like this:

```python
session = client.beta.sessions.create(
    agent=AGENT_ID,
    environment_id=ENVIRONMENT_ID,
)
```